**Making the model its own first line of defense**

To teach Claude to tell a user's legitimate instructions apart from adversarial content met during a task, Anthropic places injected material inside simulated web pages and application interfaces. A reward follows when the model spots the malicious instructions and declines to act on them. This reinforcement learning process is what Anthropic calls training-time robustness. The description appears in "Best practices for computer and browser use with Claude" (May 13, 2026), an article covering Opus 4.6, Sonnet 4.6, Haiku 4.5 and Opus 4.7.